# Code review: a Claude Code `PreToolUse` hook meant to stop a tool call

`PreToolUse` is the Claude Code hook event that fires before a tool call runs. The author wants this Bash command hook, which isn't async, to prevent the call and tell the user why. This is its failure branch:

```bash
echo "Checking build status..."
echo '{ "continue": false, "stopReason": "Build failed, fix errors before continuing" }'
exit 0
```

**Comment 1, must fix: remove the first `echo`.** A hook that returns JSON should put nothing else on stdout. Because this hook isn't async, the progress line keeps Claude Code from reading the object as JSON. Text that the shell profile echoes at startup would cause the same failure.

**Comment 2, must fix: the tool call is not blocked.** The `continue` field is `true` by default, and `false` makes Claude end its turn once the hook has run. That is not a block on a `PreToolUse` call. The hook also needs to return `permissionDecision: "deny"`.

**Comment 3, keep: `stopReason`.** The user is shown this message whenever `continue` is `false`. It also remains in the conversation, so Claude sees it if the conversation goes on. Word it for both readers.

**Comment 4, know the edges of the stop.** On `PreToolUse` and `PostToolUse`, the stop takes effect even if the tool call fails or completes while Claude is still streaming a response. When the permission check refuses a `PreToolUse` call, however, the stop doesn't apply.

**Comment 5, scope.** If this hook fires inside a subagent, `continue: false` halts that subagent only.